An accounting app reconciles invoices in bulk. After a customer adds funds to a session that had hit its spending cap, the app waits for work to restart. Nothing runs, and the screen hangs.

In Claude Managed Agents (beta), a budget change only restarts what the budget is holding. With dynamic workflows, that could be a workflow run (a multi-thread job the agent started), a thread, or an unread notice that a run ended. A notice being held by your interrupt isn't counted.

If the session reports `budget_reached` and none of these is still waiting, raising or removing the budget starts no work. The session instead sends a fresh `session.status_idle` that lacks `budget_reached`. The app should accept two outcomes after the update: work resuming, or this new idle event, which signals that the cap is lifted and the budget had left nothing to resume.